A freelance market researcher's agent has finished a competitor write-up in the cloud, and she wants the document on her laptop.

With Claude Managed Agents this takes two calls once the session (a single run of the agent) is `idle`: list the files scoped to that session, then download one by its ID. In the curl commands below, `BASE` is `https://api.anthropic.com/v1` and `H` is an array of request headers that includes the API key and `anthropic-beta: managed-agents-2026-04-01`.

```bash
curl -sS "$BASE/files?scope_id=$SESSION_ID" "${H[@]}" | jq -r '.data[] | "\(.id) \(.filename)"'
curl -sS "$BASE/files/$FILE_ID/content" "${H[@]}" -o output.md
```

The first command prints each file's ID and name, and the second saves the chosen file. If she prefers the `ant` command-line tool, the equivalents are:

```bash
ant beta:files list --scope-id "$SESSION_ID" --beta managed-agents-2026-04-01
ant files download --file-id "$FILE_ID" --output output.md
```